**Q: What options go in the server-side settings for MCP Events? Can I leave the object empty?**

You can leave it empty. In SEP-3415 (the MCP Events extension, created 2026-10-05, for protocol revision `2026-07-28` and later), the server's settings object has a single member, `listChanged`. It is an optional boolean that defaults to `false`, and it says whether the server sends `notifications/events/list_changed`, the notice that its event types have changed.

An empty object still declares event support, just without list-change notifications:

```json
{
  "extensions": {
    "io.modelcontextprotocol/events": {}
  }
}
```

Set `"listChanged": true` inside that object if your server will send the notification. The settings object sits under the `io.modelcontextprotocol/events` key in the capabilities returned from `server/discover`.